**We're building a chatbot and a code-completion feature. Am I right that this is the sort of work Anthropic had in mind for the Trainium2 version of Claude 3.5 Haiku?**

Yes, both were named. In its December 3, 2024 announcement, Anthropic called latency-optimized Claude 3.5 Haiku, which runs on AWS Trainium2 chips in Amazon Bedrock, "the ideal choice for use cases ranging from code completions to real-time content moderation and chatbots." Anthropic tied that recommendation to speed, saying latency optimization could give Claude 3.5 Haiku up to 60% faster inference. The feature was in public preview at the time.